To have the recent sessions of selected agents reviewed and the risks reported for each agent, a team running self-hosted Claude Managed Agents uses the feature called risk detection. The switch for it lives in the console on the team's own server, which is also where an administrator picks the agents that the checks review.